# Worked example: reading a Claude Code plugins directory after moving it

A developer sets `CLAUDE_CODE_PLUGIN_CACHE_DIR` to `/work/claude-plugins`. That path replaces `~/.claude/plugins` as the plugins root, the directory where Claude Code keeps plugin files and state records. Later the developer lists part of both locations:

```text
/work/claude-plugins/
  installed_plugins.json
  installed_plugins.unreadable.<date>.<hash>.kept
  known_marketplaces.json
  known_marketplaces_claudeai.json
  flagged-plugins.json
  mcpb/

~/.claude/plugins/
  synced/
  .trash/
```

**Why two folders stayed behind.** `synced/` and `.trash/` ignore the variable. The first contains plugins synced from the developer's claude.ai account. The second contains those the sync removed, which happens for example after turning a plugin off on claude.ai or stopping the sync.

**What the records say.** `installed_plugins.json` answers which plugins are installed. `known_marketplaces.json` answers which marketplaces were fetched, and the `_claudeai` file is there because a marketplace hosted on claude.ai is recorded in it instead. `flagged-plugins.json` names plugins flagged as removed after a marketplace delisted them.

**What `mcpb/` is.** It holds what Claude Code extracted from MCP bundles declared by plugins, and it requires v2.1.324 or later.

**What the `.kept` file is.** It is one of two kinds of dated copy. Claude Code writes these copies before it rebuilds an `installed_plugins.json` that it can't read, or before it drops install records that no version of Claude Code can use. The other kind is named `installed_plugins.set-aside.<date>.<hash>.json`. Both age out on the schedule of the `cleanupPeriodDays` setting.